Six read-only nested attributes, two with no fields listed, make up the reply mode entry under `sources` for a Claude Tag Slack channel in the Anthropic Terraform provider (public beta). The pair whose nested schemas are empty is `default` and `slack_default`. The remaining four, `slack_channel`, `slack_grid_channel`, `slack_parent_channel` and `slack_workspace`, each carry identifiers. All six sit under `sources.reply_mode` on the `anthropic_beta_claude_tag_slack_channel` resource.